# Pre-deployment checklist for new Claude Code managed settings

Claude Code managed settings are an administrator policy for Claude Code. Creating them can affect behavior unrelated to the key that you are adding. If you administer Claude Desktop on third-party (3P), go through these checks before a rollout.

1. **Do developers sign in to the Enterprise Admin Console from Claude Code?** If they do, name your organization in the managed settings as well. Otherwise your console settings are ignored by Claude Code in the terminal and in VS Code.

2. **Is there a per-user Windows policy?** A policy under `HKCU\SOFTWARE\Policies\ClaudeCode` is replaced by the new settings. Copy over the keys that you still need.

3. **Do users run Windows Subsystem for Linux (WSL) sessions on a Windows device?** Once you create `managed-settings.json` there, those sessions are blocked until you allow them. Set Claude Desktop's app-behavior key `disableWslSessions` to `false` in machine policy (`HKLM`). The sessions that you allow won't get your key, because the Windows file doesn't apply inside WSL by default.

4. **Did users apply their Claude Desktop configuration locally?** New settings on the device can then limit file downloads from SSH and WSL sessions.

5. **Has a test machine run the settings?** Deploy there first, then start a new Code session. A message beginning `Your organization's policy isn't fully applied` means that you should check the policy status on the device or on the remote host. Don't treat silence as confirmation, since Claude Code can leave out part of your policy without showing any message.